The suggested Claude Cowork prompt for turning a long thread or email chain into a decision record reads:

```
Tell me what was actually decided, who owns each next step with the date they committed to, and what's still open or contested. Append it to the decision log: decision, owners, open questions, links back to the source messages. No commentary, just the record.
```

It is used with the Decisions folder as the working folder, so Claude can append the entry to the running log kept there.